One result per call means a pause: on the Claude Messages API, nothing further happens in the conversation until that lone result shows up. Several results for the same call remove the pause, because the exchange moves on while the tool keeps running. The first arrangement is an ordinary tool call. The second is an async tool call, part of the async tools feature that select models, including Claude Mythos 5.2, support.